"Use a different login" is the option to select when an existing account with an app uses a different email from the Claude account, because continuing with Claude may create a second account. Anthropic can't merge duplicates, so a user who ends up with two contacts the app's team. If the account was originally created with Claude, "Continue with Claude" signs the user back in. If the emails match, each app decides whether to open that account or ask for a one-time login. These cases apply to signing in to other apps with Claude, a beta feature.